"Pillar 2 — Landscape" is one part of the in-house path of `/cold-start-interview`, the setup skill in the litigation-legal plugin of Anthropic's claude-for-legal GitHub repository. It collects litigation-specific context under seven headings: business context, dispute patterns, frequent adversaries, the outside counsel bench, frequent fora, document storage and conflicts clearance. Business context is a single paragraph on what the company does and why it gets sued, and dispute patterns covers matter types, frequency and posture. General company details are not gathered in this pillar, because the company profile lives in Pillar 0.